**Worked example: turning Zoom plugin scenarios into a requirements list**

Suppose a company that teaches online courses is planning an iOS app on the Zoom Video SDK. It wants scheduled classes, live events with an audience, and a help desk. The partner-built Zoom plugin for Claude, found in Anthropic's `knowledge-work-plugins` GitHub repository, has a page of iOS High-Level Scenarios in its `video-sdk` skill, and three of those scenarios correspond to the three features.

**Classes.** These map to the scenario called training cohorts, a cohort being a group that takes a class together. The team writes down session templates for cohort classes and controls for the facilitator. It also records the plugin's implementation point: handle layouts across multiple scenes, and make lifecycle cleanup predictable.

**Live events.** The premium creator rooms scenario fits here. From it the team takes host and moderator controls, rules for audience visibility, and a hand raise queue. It adds speaker highlights and a participant list that is event-driven, so that events are what update the list.

**Help desk.** For this the team uses iOS-first support escalation. A learner starts in text support and moves to live video without leaving the app. The accompanying requirement is to persist the case context while the session state changes, so the details of the learner's case remain after the switch.

The resulting list has three groups:

- Training cohorts: session templates, facilitator controls, multi-scene layout handling, predictable lifecycle cleanup
- Premium creator rooms: host and moderator controls, audience visibility rules, hand raise queue, event-driven participant list, speaker highlights
- iOS-first support escalation: in-app transition from text to live video, persisted case context